**Claude Code hangs at peak hours behind our gateway, sometimes with a 502**

*Developers say responses take ages to start when everyone's online, and a few see 502s. I expected an overloaded gateway to reject requests right away. What's going on?*

A Claude apps gateway replica that has hit its concurrent upstream request limit (256 by default) doesn't turn new requests away. It holds them inside the gateway until a slot opens, and the developer experiences that as a slow start or an apparent hang.

The 502s can come from the same queue. On an upstream configured with `provider: anthropic`, a request that has waited longer than `timeouts.upstream_ttfb_ms` abandons that upstream. If no later upstream serves the request, it fails with a 502. Adding replicas or raising the per-replica limit lets the gateway serve more requests at once.